**Quick gut check: when is extending EFS to the customers of our Claude product the right call?**

Enterprise Frontier Safeguards (EFS) fits when the customers you serve Claude to want any of these three things:

1. Models that require 30-day data retention.
2. A say in who holds their safety data, which under EFS goes to a bucket held by you or by them.
3. Review of safety-monitoring findings by your team or their own team instead of Anthropic's.

If the need is for your own staff's work with Claude, that is a different route: getting EFS for your internal organization. Offering EFS to customers is in beta, and it requires Anthropic's approval for your company.